# Review Checklist for a Browser `form_input` Call

In the Claude Messages API, a call to the browser toolset's `form_input` action, which sets the value of a form element, appears as a `BrowserFormInputToolUseBlock`. The questions below cover what to examine when reading one.

1. **Does the `id` fit the pattern?** It is a string matching `^[a-zA-Z0-9_-]+$`. The same pattern applies to the blocks for `file_upload`, `find` and `get_page_text`.

2. **Who made the call?** The `caller` field, a `ToolUseCaller`, identifies the invoking party. That party is either the model directly or a server tool acting on the model's behalf.

3. **Is the input complete?** `BrowserFormInputInput` consists of a `target` of type `BrowserRefTarget`, a `value` of type `BrowserFormInputValue`, and an optional `tab_id`.

4. **Is the value an allowed type?** A `BrowserFormInputValue` is one of three things: a string, a number or a boolean.

5. **Where did the reference come from?** The target carries `type: "ref"` and a `ref` string such as "ref_7". This element reference identifies an element on the page and is returned by a prior `read_page` or `find` result.

6. **Is the reference still fresh?** Navigation or a major re-render makes a reference stale.

7. **Is the tab the right one?** References are scoped to the tab that produced them. The `tab_id` field (string or null) names the tab to act on, and leaving it out means that the active tab is used. The `find` and `get_page_text` inputs treat `tab_id` in the same way.